**I told my manager Anthropic holds a spare copy during a bucket outage. Was I wrong?**

*We send Sealed Safety Data to our own Amazon S3 bucket under Enterprise Frontier Safeguards (EFS, beta).*

Yes, correct that message. When Anthropic can't write Sealed Safety Data to your customer-owned bucket, it doesn't send the data to Anthropic-managed storage instead. It retries the writes, and only for a limited time.

There's also a deadline. On Claude Platform, Anthropic deletes whatever it hasn't recovered about 72 hours after the Sealed Safety Data was sent. On Claude Platform on AWS the time can be shorter, so tell your Anthropic account team as soon as you notice a failure. The recovery that Anthropic runs after you restore the bucket isn't guaranteed to succeed.